Kwame is writing the validation layer for an agent that browses property listings. Before his code runs a request to read a page's structure, it must check the arguments, so he needs to know which ones exist and which are required.

For the `read_page` tool in the Claude Messages API's browser toolset, none are required. There are four inputs, `depth`, `filter`, `ref` and `tab_id`, and each is optional and may be null.

`ref` is the element reference to read a subtree from; leaving it out reads from the page root. `tab_id` names the tab to act on and falls back to the active tab when omitted. Kwame's validator should therefore accept an empty input as well as one like this:

```json
{"depth": 15, "filter": "interactive", "ref": "ref_7", "tab_id": null}
```